**Decision guide: v0 or a later version in launch-your-agent?**

Anthropic's launch-your-agent skill builds agents on Claude Managed Agents in versions, with v0 as the first launch. Its baseline is a single Opus-class agent (Sonnet where speed or cost weighs more) with the full toolset, a cloud environment, drafts-only output and an Outcome kickoff through `user.define_outcome` at max_iterations 3. These questions decide what joins that baseline.

**Does the core job need the primitive, and can it be wired now?** If both are true, the connector, memory, custom tool or skill, or schedule belongs in v0.

**Is the request a hard limit?** Sub-second latency and live phone calls are, and the skill keeps them apart from its defaults. A UI on top of the agent is not a limitation.

**Does the founder want the agent to take write-actions?** Gated ones, using `always_ask` or paper and sandbox variants, are possible even in v0. Drafts-first is a recommendation and not a "never".

**Is it delivery by Slack or email?** Both take real setup: an app, OAuth or a webhook, plus a vault. The skill states the guardrail (drafts-only plus an `always_ask` gate) and by default mocks in v0 and wires for real in v1. A mock is an outbox of schema-true payloads or a stubbed custom tool, following `references/mock-connectors.md`. A founder who wants the real connector now gets it, after the skill pulls the latest connector docs.

**Did it miss v0?** The skill has Claude record it in NEXT-DIRECTIONS.md at that moment, with what it is, why it was deferred and how to do it. The entry goes under a numbered version and carries one tag: not-possible, needs-credential or out-of-scope.